# Troubleshooting: State Missing After a Claude Agent SDK Container Restarts

These entries cover self-hosted Claude Agent SDK deployments (TypeScript or Python). `SessionStore` is the SDK's adapter for mirroring session transcripts to durable storage.

**A user returns and the conversation is gone.**
Transcripts live on the container's local disk by default, and that disk is lost on a restart, a scale-down, or a move to a different node. Attach a `SessionStore` adapter to every session that a user expects to resume. Example adapters exist for an object store, a key-value store, and a database, and a conformance suite tests an adapter you write yourself.

**The conversation resumes, but `CLAUDE.md` and generated files are missing.**
This is expected. `SessionStore` copies transcripts only. `CLAUDE.md` memory files and other working-directory artifacts need a mounted shared volume or a separate sync.

**The local transcript vanished after a resumed run.**
The subprocess writes locally first, and the SDK forwards a copy of each batch to the store. A fresh session's local transcript remains after the run ends. A run that was resumed from the store deletes its local copy when it finishes, which leaves the store with the only durable copy. Look for the transcript there.

**The stored transcript has gaps, yet the query finished.**
Mirror writes are best-effort. When the SDK can't deliver a batch, it drops that batch, continues the query, and emits this message:

```
{ type: "system", subtype: "mirror_error" }
```

Check whether your application received such messages during the run, and alert on them if store durability matters.